Model access and effort-level restrictions in Claude Enterprise are admin settings that decide which models members may use and how high an effort level (how much thinking Claude applies to a response) they may select. Most Claude products enforce them, including chat on web, desktop and mobile, Claude Cowork, and Claude Code from CLI version 2.1.199 onward. Claude in Chrome and Claude Security do not support these restrictions yet. A Claude Code CLI older than 2.1.199 continues to list the restricted options, but any request that uses one of them is rejected.